At a parking-garage operator, a developer starts drafting a small cleanup script to kill the sign-in credential used while connecting an occupancy MCP server to Claude. She can't find anything for the script to call, and she doesn't need to.

Her deployment is the programmatic-access Docker Compose install of MCP tunnels on Claude Platform, currently in research preview. There the setup component, run with `docker compose run --rm setup`, authenticates through Workload Identity Federation to fetch the tunnel token, generate a CA and server certificate, and register the CA with Anthropic. Workload Identity Federation tokens are short-lived: the default lifetime is 1 hour, and they expire automatically. Once setup has completed, nothing is left to revoke.

The tunnel token is a separate credential. It stays in `data/tunnel-token` and is exported as `TUNNEL_TOKEN` before `docker compose up -d`.